# Tutorial: a product-caption script in Python on the Messages API

An online shop wants a short caption for each catalog item. Every item is one request and one reply, which is the case that the Messages API serves best: it gives direct access to Claude models and suits single-turn responses and low-level control. Should the script later grow into a conversation or an agent, remember that this API leaves the history, the tool loop and the sandbox to you.

**Step 1. Install the Anthropic Python SDK.**

```bash
pip install anthropic
```

**Step 2. Shortlist models.** Two fit a job like this one. Claude Sonnet 5.6 (`claude-sonnet-5-6`) is the everyday-tasks model, with the best combination of speed and intelligence, at $2 per million input tokens and $10 per million output tokens. Claude Haiku 5.5 (`claude-haiku-5-5`) is the fastest model and targets high-volume, latency-sensitive tasks. Its prices start from $0.10 per million input tokens and from $0.50 per million output tokens.

**Step 3. Send a request.** Import the package, construct a client, call `client.messages.create`, and read `message.content`.

```python
import anthropic

client = anthropic.Anthropic()
message = client.messages.create(
    model="claude-sonnet-5-6",
    max_tokens=1024,
    messages=[{"role": "user", "content": "Write a caption for a blue ceramic mug."}],
)
print(message.content)
```

To try the faster model, set `model="claude-haiku-5-5"`.

**Step 4. Check room to grow.** Product photos and captions in other languages don't force a different model. Claude Sonnet 5.6 and Claude Haiku 5.5, like Claude Opus 5.6 and Claude Fable 5.2, accept text and image input, produce text output, are multilingual, and support tool use.